Check for paused agents ahead of retiring risk detection, the feature that reviews agent sessions, from a self-hosted Claude Managed Agents server. Any of them that you plan to use again should be resumed now, while the console is still able to do it. The console stops being able to resume them when the feature is disabled on the server. That point arrives when you apply `serve: false` under `risk_detection` in the settings file.